An alert fires at a parcel-locker company: the customer-help agent had two servers a minute ago and now has one. The engineer had just finished bringing everything back after a rollback and suspects a crash.

A short dip like this is expected for autoscaled self-hosted Claude Managed Agents servers on Kubernetes. After a stop for an upgrade, rollback or restore, they are started with two runs of the server's `helm upgrade`. The first carries `--set server.autoscaling.enabled=false --set server.replicas=2`. The second, made once the servers are ready, omits those options to re-enable autoscaling, and that is when the number of servers briefly drops to one.

A conflict message from Helm during this restart is a different matter. In that case, the engineer follows Anthropic's fix for `.spec.replicas` conflicts.